The key and bucket in Enterprise Frontier Safeguards (EFS) for customer traffic (beta) can be held by you, as the company serving Claude, or by your customer. The bucket receives Sealed Safety Data, which is encrypted copies of prompts and responses, and the optional customer-managed key encrypts a workspace's data. Anthropic's recommendation is that you hold both, unless a customer needs their own. Your choice also settles whom a key or bucket failure affects and whether a customer might see parts of your prompts.